Sign-in sessions and trusted devices are cleared wherever a member uses Claude, including in other organizations and on individual plans, when an organization sends `POST /v1/organizations/users/{user_id}/sign_out` for that member. The sessions end and the trusted devices are removed. The Claude platform's beta organization Users API names this endpoint Sign Out User.